Before signing off on a new note-taking subscription, a finance director asks what results the vendor can point to and whether anyone outside the company has praised it. For Circleback, a meeting intelligence platform built on Claude, Anthropic's customer case study lists three outcomes. With Claude, Circleback saves customers hours each day while providing peace of mind. It enables companies to replace siloed tools with a shared source of truth. It also created an overall quality and ease of use that TIME recognized as a top pick. Of the three, the TIME recognition is the one that comes from an outside publication; all three are reported in Anthropic's case study.